**If I mention SOC 2 or audit prep while using the Operations plugin for Claude, that should point to a compliance skill, right?**

That's right. The Operations plugin includes a skill named `compliance-tracking`, which tracks compliance requirements and audit readiness. Its trigger phrases, meaning the wording listed for invoking the skill, include both of the ones you mentioned. The phrases named in its description are "compliance", "audit prep", "SOC 2", "ISO 27001", "GDPR", and "regulatory requirement". Some are general terms, such as "compliance" and "regulatory requirement", while "SOC 2", "ISO 27001", and "GDPR" are specific names.